**New to agents: when is it OK to execute a strict tool call from Claude Fable 5?**

*I found lots of advice about calls that go missing, get cut off or don't match, and I can't tell what's relevant.*

Execute tools only when the response's `stop_reason` is `tool_use`. That advice holds for Claude Fable 5 and every Claude 5.5 or earlier model. The warning about when to run tool calls in the strict tool use guide also binds you, since it applies to all models. Strict tools are the ones that you mark with `strict: true`.

The other guidance that you found, on strict calls that are missing, cut off or don't match, describes only models later than Claude 5.5, so don't base your Claude Fable 5 handling on it.